**`listen_addr`, `log_level`, `shutdown_timeout`, `local_tunnel_client`, and `tls`**

These keys open `config/mcp-proxy.yaml`, the file that configures the proxy (`mcp-proxy`) in the reference Docker Compose stack for a Claude Enterprise MCP tunnel:

```yaml
listen_addr: ":8080"
log_level: info
shutdown_timeout: 30s
local_tunnel_client: true
tls:
  cert_file: /data/tls.crt
  key_file: /data/tls.key
```

With `local_tunnel_client: true`, the proxy refuses unknown keys in this file. The `tls` paths name the server certificate and its key. The Compose file gives the proxy a `stop_grace_period` of `35s`, longer than the `shutdown_timeout` here.